**Briefing: where the Skills over MCP beta is unavailable**

Skills over MCP lets MCP servers deliver skills to Claude alongside their tools. Anthropic's changelog entry of November 24, 2026, which introduced the beta, listed several exclusions. They fall into four groups.

**Organizations.** Some organizations can't use Skills over MCP during the beta, among them those with HIPAA, zero data retention, or FERPA. A second restriction concerns skills from connectors in particular, which some other organizations can't use, including those with customer-managed keys. Both lists name examples and are not presented as complete.

**Ways of reaching Claude Code.** For the length of the beta, the feature is absent from claude.ai/code, from the SDKs, and from Claude Code used through cloud platforms.

**Web and Desktop.** When the beta was announced, Enterprise plan users did not yet have Skills over MCP on the web. Separately, skills from connectors are not supported in the Desktop app.

**Models and sessions.** Claude Opus 4.7, Claude Sonnet 4.6, and older models don't work with Skills over MCP. HIPAA sessions don't either.

HIPAA therefore appears at two levels. Organizations with HIPAA are among those excluded from the beta, and HIPAA sessions are named on their own as a place where the feature doesn't work.